# Triage: reading a validation report with five findings

A developer selects **Validate** in the Claude plugin directory's developer portal and gets five findings. Those that block must be fixed before submitting, so they come first.

**Blocking**

- **License missing.** The directory lists no plugin without a license. Setting `license` in `plugin.json` clears the finding, and so does adding a `LICENSE` file to the plugin folder.
- **README too short.** The README has 30 words of prose and several long code blocks, whose words aren't counted toward the minimum of 40. Since this text becomes the listing's description, the developer writes more prose in `README.md`, the preferred file name. An absent file would have produced **README missing**.
- **.mcp.json can’t be parsed.** A stray comma made the JSON invalid. While in the file, the developer confirms that each entry fits the MCP schema and that the remote server has a `type` of `http`, `sse` or `ws`. Its `url` may be an absolute `https://` or `wss://` URL, a `${user_config.KEY}` reference, or `""` for no fixed endpoint; other schemes block as **MCP server URL is not https**.

**Held for a reviewer**

- **Files or downloads the validator couldn’t inspect.** A 300 KiB data file exceeds the limit: files that aren't images or fonts must be under 256 KiB. More than 512 files raises the same finding.
- **Uses a credential from the user’s machine.** A README example reads `$GITHUB_TOKEN` from the environment and sends it to a server. The developer rewrites it to ask through `userConfig`. Had an HTTP hook sent the token, this would have blocked.